People often pad later messages with reminders such as "and remember to check my reasoning as we go," in case an early request gets lost. That habit can be dropped when the task is tracing a confusion to its source and turning it into lessons with Claude Opus 5.5. The recommended approach is to say it once: put what you want at the start of the conversation, then trust the model to carry it forward while it asks diagnostic questions and builds your learning materials.